An engineering manager notices that one outgoing oncall calls every odd graph an incident while another writes a page of history for each outage. The `oncall-handoff` report template in Anthropic's claude-tag-oncall plugin settles both habits. Something qualifies for the Incidents section by a high-urgency page or a formal declaration, "nothing else." A strange graph that produced neither stays out of that section. Each qualifying incident gets one block, ordered newest first, and each block has four lines. For the engineer who wants to write more, the template's rule is that "if a fifth is needed, the incident deserves a postmortem, not a longer block." The fuller account belongs in that postmortem, and the handoff block stays at four lines.